A sales team's assistant connects to their customer database through an MCP server. For a training session with new hires, the developer wants one run without that connection. She sends `"mcp_servers": []` and gets a 400 error.

In Claude Managed Agents, `agent_with_overrides` changes an agent's configuration for one session. Clearing `mcp_servers` returns a 400 when the effective `tools` still contains an `mcp_toolset`, a tools entry that references one of the agent's servers. Her request omitted `tools`, so the session inherited that entry.

The fix is to override `tools` in the same request and drop those entries. In this Python example, `tools_without_mcp` is her list of the agent's tools minus the `mcp_toolset` entries:

```python
session = client.beta.sessions.create(
    agent={
        "type": "agent_with_overrides",
        "id": agent.id,
        "tools": tools_without_mcp,
        "mcp_servers": [],
    },
    environment_id=environment_id,
)
```

That list replaces the agent's tools in full, so it names every tool the session keeps.